Better long-term iteration on a multi-context-window task comes from ordering the work so that tests exist before implementation begins. With current Claude models, such as Claude 4.6 and later models or Claude Haiku 4.5, a developer asks for the tests up front and adds a reminder of their importance: "It is unacceptable to remove or edit tests because this could lead to missing or buggy functionality." Claude is also asked to keep track of those tests in a structured format, and `tests.json` is one example of a file for that purpose.